**Q: I heard I can kick off Claude 3D Builds just by asking for it in a conversation. True, or do I have to dig through a menu?**

It's true. Asking Claude to use 3D Builds in a chat is one of the two ways to start. The other route goes through the sidebar: open Your library or Artifacts, select +, and then choose 3D Builds. Either sidebar location works for that second route. Claude 3D Builds is Anthropic's feature for describing an object and having Claude design a 3D model that you can refine, test, and build. Anthropic introduced it in beta on Dec 21, 2026, on the Pro, Max, and Ultra plans.